The Amazon Bedrock (bedrock-runtime) page of the Claude Platform documentation covers calling Claude through the `bedrock-runtime` endpoint, which is the Bedrock endpoint that offers the InvokeModel and Converse APIs. Its address is https://platform.claude.com/docs/en/build-with-claude/claude-on-amazon-bedrock-legacy. The page is relevant to Claude Haiku 4.5 users because that model is available on the endpoint under the Bedrock-style ID `global.anthropic.claude-haiku-4-5-20251001-v1:0`.